**We're choosing between Google Cloud and Microsoft for hosting Claude and want `anthropic_access` events. Which option delivers them?**

Only one of those options does: Claude Models on Google Cloud (Anthropic managed). It generates Access Transparency events, the records of human access to your content by Anthropic personnel, within the Compliance API, and you read them with Google Cloud credentials.

Check the variant carefully, because Claude Models on Google Cloud (Google managed) is a partner-operated platform and is not covered. There you refer to the platform's own transparency controls. On Microsoft Foundry, Access Transparency is not available.